**Which ZoomInfo tools in Claude deal with audiences, engagements and GTM context?**

Five of the tools listed for the ZoomInfo connector in the Claude marketplace cover those areas. Audiences have `browse_audiences` and `get_audience`, engagements have `browse_engagements`, and go-to-market (GTM) context has `get_gtm_context` and `update_gtm_context`. GTM context therefore has both a get tool and an update tool, while the audience tools are named browse and get. In ZoomInfo's listing, an audience is what a result set can be saved as in ZoomInfo for activation. The same listing describes ZoomInfo as a "GTM intelligence layer" for revenue teams.